Vague wording that allows several readings, two files that point in conflicting directions, and a file so long that each rule receives less attention all lower how reliably instructions are followed in Claude Code. These writing problems become the main suspects after loading has been ruled out, meaning `/context` lists the file among the session's memory files. At that point, look at the specificity, size and structure of the `CLAUDE.md` text.